Olumide's retail company reaches Claude through Claude Platform on AWS. He copied a teammate's bearer-token curl command for listing a telemetry destination's workspaces, but his shell holds AWS credentials.

On Claude Platform on AWS, the List Telemetry Destination Workspaces call from the beta organization API goes to a regional AWS host and is signed with AWS SigV4:

```bash
curl https://aws-external-anthropic.$AWS_REGION.api.aws/v1/organizations/telemetry_destinations/$DESTINATION_ID/workspaces \
    -H 'anthropic-version: 2026-10-21' \
    --aws-sigv4 "aws:amz:$AWS_REGION:aws-external-anthropic" \
    --user "$AWS_ACCESS_KEY_ID:$AWS_SECRET_ACCESS_KEY" \
    -H "x-amz-security-token: $AWS_SESSION_TOKEN" \
    -H "anthropic-workspace-id: $ANTHROPIC_AWS_WORKSPACE_ID"
```

The region appears in both the host name and the signing string. The access key pair goes in `--user`, the session token in `x-amz-security-token`, and the request also sends an `anthropic-workspace-id` header. Olumide sets `DESTINATION_ID` to the destination's `tdst_...` ID and gets the list newest entry first.